A backend engineer avoids Auto mode and bypass permissions mode because she likes to confirm what Claude does. While testing an import screen on a development server running on her own machine, she notices that Claude submitted a fixture file from her project without asking.

The destination explains it. Claude Desktop on third-party (3P) lets Claude upload files to pages in the built-in browser during a local Code session, from version 19.39161.0 onward. When the page is on `localhost` and the file comes from the session's folders, most uploads proceed with no approval from the user. This holds in every permission mode, so staying out of Auto mode and bypass permissions mode doesn't bring the prompt back for these uploads. The site lists that restrict which sites Claude can open don't limit `localhost` uploads either. Uploads might be unavailable to users under the Enterprise Admin Console.